# Three tickets from an internal admin queue: EFS status pages

Each of these tickets concerns a company that uses Claude inside a vendor's product and applied to Anthropic from that vendor's link. The status text comes from the **Enterprise Frontier Safeguards** (EFS) application page in the Verification Portal, Anthropic's site for applying to programs. EFS is in beta.

**Ticket 1: "We were approved, and now the page says Not eligible yet."**
This can happen. **Not eligible yet** covers both an application that Anthropic didn't approve and an approval that has ended. In this ticket, the page states when the company can apply again, so the admin waits until then and clicks **Apply again**. Without such a statement on the page, the step would be **Contact support**.

**Ticket 2: "It says You're approved, but the button is Set up organizations."**
The EFS terms aren't open to the company, and **Contact support** is the route for EFS. The data retention exemption, under which Covered Models (those that require data retention) run under the vendor's Legacy zero data retention (Legacy ZDR), remains available where Legacy ZDR applies. It involves accepting no terms. The vendor must have Legacy ZDR and must have completed its own steps with Anthropic, and Cyber Verification Program requests aren't covered.

**Ticket 3: "Setup isn't open for this organization yet."**
The company is approved, but the organization in question can't accept the terms. The admin clicks **Contact support**.

Support is therefore the next step for EFS in tickets 2 and 3, and also for **Not eligible yet** when the page doesn't say when reapplying is possible.